Someone who wants to author a new skill about Confluent Cloud, Confluent Platform, Apache Kafka or WarpStream, among other technologies, can use an existing skill built for that purpose. It produces Confluent-specific skills intended for external users. In the Claude plugin marketplace it is part of the Streaming Skills Plugin, where its name is `confluent-skill-creator`.